A developer supporting a finance team asks what Claude does, step by step, when someone requests an export that its tables don't cover.

Step 1b of the tres-report-create skill (TRES Finance plugin for Claude Code) gives eight steps, run with the tres-mcp server's tools:

1. Get `exportType`, `entitiesType` and `llmDescription` from `availableReportTypes`.
2. Pick the trigger query from `entitiesType`.
3. Run `introspect(<query>)` for exact argument names and types.
4. Optionally run `build_query(<query>)` for a template.
5. Run `validate_query` on the assembled query before executing.
6. Trigger with the four export parameters (`exportFormat`, `exportName`, `currency`, `outputFormat`), adding timestamps only if the query exposes them.
7. Poll; on an error, apply the skill's error-to-fix table and re-trigger.
8. On DONE, return the link and record the working recipe.